**Q: PHP dev here. What's the largest output cap Claude Sonnet 5.5 allows, and should a coding agent really use all of it?**

The maximum is 128,000 tokens, and yes: for agentic coding on Claude Sonnet 5.5, set the cap to 128,000 and stream the response.

In the PHP SDK the field is `maxTokens`, as it is in Java. C# and Go spell it `MaxTokens`, and the API's own name is `max_tokens`. Whatever the spelling, the limit has to hold the model's thinking as well as its reply. Thinking tokens count toward it even when the thinking content isn't returned to you, so a cap sized by looking at visible output alone may be too tight.